Submitting one Message Batch with 5,000 items to Claude's Message Batches API uses 5,000 places in the processing queue, not one. An item keeps its place until the model has processed it successfully, and for that whole time it counts against the queue limit. The unit being counted, a single part of a Message Batch, is called a batch request.